A code review tool for firmware teams runs in one Google Cloud project and calls Claude Models on Google Cloud (Google managed). Its maintainer plans to add Claude Models on Google Cloud (Anthropic managed) in the same project, and wonders whether Anthropic must confirm ownership separately for each.

The project is what gets linked. A Google Cloud project linked to an Anthropic organization, meaning one that the organization has proved it administers, covers two platforms: the Anthropic managed one and the Google managed one. Linking starts by entering the project's ID in the Verification Portal, where Anthropic's programs are requested.

Timing matters here. If he sets up the Anthropic managed platform after linking, he clicks **Refresh** on the project under **Linked accounts**. That verifies the project again and links its new Claude Platform organization to his. He can't undo that link himself, so he checks for reasons to wait first.